Every week, the head of an AI center of excellence at an insurance firm receives more employee-written Claude instructions proposed for company-wide use. Three reviewers read them by hand, each looks for different things, and approvals are inconsistent.

These submissions are Claude skills, instructions that tell Claude how to do a specific task. Anthropic recommends creating a skill-audit skill, meaning a skill whose job is to run standard checks on other skills. It is run at two points: before a skill is approved for org-wide distribution, and before a skill is included in a plugin, which is a package of skills and connectors distributed to specific teams or the whole organization.

Her team writes its standard checks into that one skill and runs it on each submission. One rule worth vetting for is that skills should never contain credentials; authenticated access should go through a connector.